`https://identity.anthropic.com/users` is the `iss` value that a genuine Linked billing callback carries (Claude Platform OAuth, beta), and it shows that the callback came from Claude. The callback's `state` must also equal the one you stored, which shows that the same browser came back. Stop when either value is missing or different. An `error` parameter in place of a code means no connection was made.

```python
if not secrets.compare_digest(params.get("state", "").encode(), state.encode()):
    raise ValueError("state does not match")
if params.get("iss") != "https://identity.anthropic.com/users":
    raise ValueError("iss does not match")
if "error" in params:
    raise PermissionError(params["error"])
```